The statuses **Test link only** and **Not approved** are where connectors land after a canceled review request in sign-up from your connector, a beta feature that offers **Continue with Claude** to people who add a connector. The cancellation happens when a change to the OAuth app (the one your live server uses) starts a review of the app while the connector request is open. Each connector in that request returns to one of these two statuses. A new connector review request can follow once the app's review ends.